A community forum administrator pastes the house rules and a post into one prompt and asks Claude whether to publish it. When a member disputes a rejection, she can't point to the rule that decided it. The content moderation pipeline in the Claude Cookbook guide "Content policy enforcement with Claude" separates the two jobs. Its extractor, the Claude call that reads each piece of content, runs with this system prompt in the Python `messages.create` call:

```python
system="You extract facts. You decide nothing about policy; report only what you observe."
```

Claude therefore reports only fields, such as `disclaimer_present` or `text_coverage` in the guide's synthetic ad example. The policy decision comes from a deterministic rule engine that never calls a model, and every rule that fires names its policy clause.